**Do I have to go back to INSERT mode before ← will open the agent list in Claude Code? I remember it doing nothing in NORMAL mode.**

Only on releases before Claude Code v2.1.219. Back then, with vim editor mode on, both the gesture and its footer hint were limited to INSERT mode, and `←` on an empty prompt in NORMAL mode did nothing.

Version 2.1.219 extended it. With vim editor mode on, pressing `←` on an empty prompt opens agent view from NORMAL mode as well as INSERT, and the footer's `←` hint shows in NORMAL mode too. Agent view is the research-preview screen for background sessions, also opened from the shell with `claude agents`. The prompt must be empty in either mode.